A developer who is prototyping quickly, running experiments, extracting simple data, or changing the required fields often has a good match in one particular technique for Claude on Amazon Bedrock. That technique is the flexible schema approach: a single tool named `to_json` accepts any object structure, and the prompt states which fields to return. Its results are not quite as good as those from a schema dedicated to the task.